**Q: I asked Claude Sonnet 5.5 for one small code change, and the diff also has a new test and some docs. Does that mean it misread my request? I thought extras only happened at the top effort levels.**

The extras alone don't point to a misreading. When coding, Claude Sonnet 5.5 tends to add tests, documentation, and small supporting files that follow your repository's conventions, even if nobody asked for them. The change you requested stays close to what you described.

This isn't limited to the top levels either. It happens at every effort level (the setting for how much the model thinks) and grows at higher effort. Most teams will welcome the additions, and a system prompt instruction can limit them if yours doesn't.